While labelling events for an internal dashboard, an operations analyst needs a plain-language description of the moment when the rules for keeping Claude Code content changed. He does not want to guess from the event's name.

The relevant Claude Compliance API activity is `org_claude_code_zero_data_retention_disabled`. It means that a primary owner disabled zero data retention for Claude Code. As a result, Claude Code content is retained according to the organization's data retention settings. His label should carry both parts: the role that made the change and the settings that now govern the content.

He fetches these events from the activities endpoint with the type filter:

```http
GET /v1/compliance/activities?activity_types[]=org_claude_code_zero_data_retention_disabled
```

The `activity_types[]` filter cannot be sent together with `exclude_activity_types[]`.